**We're a processor. Which DPA terms will the privacy-legal interview quiz us on?**

For a company acting as processor, where customers send it a DPA (data processing agreement), the cold-start interview of the privacy-legal plugin in Anthropic's claude-for-legal repository covers six positions:

- Whether you push your own standard DPA or take customer paper.
- Audit rights: whether a SOC 2 report is your offer, or you accept on-site audits.
- The shortest breach notification window you have agreed to.
- Subprocessor approval: whether customers get notification only or a veto.
- Data location commitments, such as whether you can commit to a region.
- Deletion on termination: how many days it takes, and whether you certify it.